**Is hardcoding anthropic-workspace-id redundant with the environment variable?**

*I'm cleaning up a C# service that calls the Claude API with an API key. It puts `anthropic-workspace-id` into `ExtraHeaders`, and the host also defines `ANTHROPIC_WORKSPACE_ID`. The SDK picks up the variable anyway, so I can delete the code, right?*

Keep the code. When the client authenticates with an API key, the Anthropic C# SDK sends no header as a result of `ANTHROPIC_WORKSPACE_ID` being set. If you removed the `ExtraHeaders` entry, your requests would go out without `anthropic-workspace-id`. The explicit setting is what carries it:

```csharp
using Anthropic.Core;

AnthropicClient client = new(new ClientOptions
{
    ExtraHeaders = new Dictionary<string, string> { ["anthropic-workspace-id"] = "wrkspc_..." },
});
```